A lookup table at a warehouse-forecasting startup maps each service account to a team name. Since the startup began running Claude Managed Agents sessions, the join leaves one account unmatched, with an ID that begins `svac_` and no key beside it.

Nobody on the team has to have created it. The Usage and Cost Analytics API (beta, header `anthropic-beta: analytics-usage-cost-2026-08-24`) attributes token usage from some Claude Managed Agents sessions to an Anthropic-managed service account. That account shows as the `actor`, the identity behind the usage, and its rows have `api_key_id: null`. It isn't listed with the service accounts that an organization creates, which explains the failed join.

The developer can check the pattern with this grouping:

```text
group_by[]=actor&group_by[]=api_key_id
```

The report should keep the unmatched rows instead of dropping them. Only some sessions are attributed this way, so the account's total may not cover all Managed Agents usage.